**I'm building a little dashboard that shows an environment's work queue on Claude Models on Google Cloud (Anthropic managed). Will read-only access do? I figured Viewer covers every GET route.**

Read-only access is enough for the dashboard, but Viewer doesn't cover every GET. `roles/claude.viewer` includes the Google Cloud IAM permission `environments.get`, which is all that these three routes need:

```
GET /v1/environments/{environment_id}/work
GET /v1/environments/{environment_id}/work/{work_id}
GET /v1/environments/{environment_id}/work/stats
```

They return the queue, one work item and the queue statistics. The exception is `GET /v1/environments/{environment_id}/work/poll`, which self-hosted sandbox workers use to poll for work. Despite its HTTP method, it requires `environments.processWork`, held by `roles/claude.user` and `roles/claude.admin` only. Keep the dashboard off the poll route, or it will get an HTTP 403 error under Viewer.